**Q: Header or body for the user profile ID? I'm on Claude Platform on AWS, with a second service on Claude Models on Google Cloud (Anthropic managed).**

Header, on both. The ID of the user profile, which attributes a request to one of your end customers, travels in `anthropic-user-profile-id`:

```
anthropic-user-profile-id: uprof_011CZkZCu8hGbp5mYRQgUmz9
```

With an Anthropic SDK, you pass the ID in the user profile argument and the SDK sets that header for you. Take care if you reuse code written for Amazon Bedrock, because that platform works the other way: it doesn't read the header and expects a top-level `user_profile_id` field in the request body. Claude Platform on AWS and Claude Models on Google Cloud (Anthropic managed) both use the header.